A software company's counsel is charting a contract claim pending in Delaware. He expects to spend the first ten minutes explaining how that state's list of required elements differs from the general one.

The `/claim-chart` skill in the litigation-legal plugin of Anthropic's claude-for-legal repository is written to spare him that step. If the practice profile's `## Company profile → Core jurisdictions` or the active matter's `matter.md` names Delaware, New York or California, which the skill calls the three most common commercial fora, Claude is told to surface the state-specific formulation alongside the baseline without asking first. The stated reason: "The user shouldn't have to teach the skill the local rule; the skill should offer it and let the user choose." For breach of contract, the skill lists a four-element baseline and a three-element Delaware version (contractual obligation, breach, damages), and he chooses between them.